**Q: Is there anything the Claude API backend does for self-hosted Claude Managed Agents that none of the cloud providers or a gateway can match?**

Two features work only when `inference.provider` is `anthropic`, the value for the Claude API.

The first is region pinning, where an agent sets `inference_geo` to fix the region in which inference runs. On `bedrock`, `vertex`, `foundry` or `gateway`, your server refuses any request that sets that field.

The second is server-side model fallback, where another Claude model can answer a request that a safety classifier declined. The other four providers have no fallback, so a declined request ends the turn with a refusal.